**How to prepare Claude before drafting an investment memo**

These steps set up Claude to write an investment memo from live financial data. The workflow uses capabilities available to Claude Enterprise customers, and the data connectors may require an existing subscription or license with each provider.

1. **Open the connector library.** It is in Claude's settings. Connectors link Claude to financial data providers, and they are the required context for this task, because they let the memo draw on current figures that nobody has to collect by hand. Browse the library for tools from financial partners.

2. **Connect Daloopa.** This connection supplies SEC filings and fundamental data.

3. **Connect S&P Global.** This connection supplies market intelligence and competitor analysis.

4. **Check Web Search (optional).** Turning it on gives Claude additional context about the company you are evaluating. If you have the new Claude experience, you will find no web search toggle, and nothing needs switching on: Claude searches the web when that helps.

5. **Consider more effort or thinking (optional).** Find the model menu next to the send button, where both the model and the effort level are changed. A higher effort level improves synthesis when Claude is combining data from multiple platforms and yields higher-quality documents. Turning on thinking is the other route to the same result, if your model has that toggle.

Steps 1 to 3 are the required setup, while steps 4 and 5 can be skipped. With the connections in place, you can describe the memo you need in the chat.